Configuration requirements for HIPAA, along with HIPAA guidance for Claude Enterprise, are published separately from the Claude API's description of HIPAA readiness, Anthropic's arrangement for protected health information (PHI). An administrator looking for them should open https://trust.anthropic.com/resources, which is the resources page of the Anthropic Trust Center. The document to find there is the full HIPAA Implementation Guide.